# Worked example: from one stop condition to three in Claude Code

A prompt hook sends your text and the event's input JSON (the `$ARGUMENTS` placeholder) to a Claude model and acts on its answer. A minimal `Stop` hook asks only whether all tasks are complete before Claude finishes:

```json
{"hooks": {"Stop": [{"hooks": [{"type": "prompt", "prompt": "Evaluate if Claude should stop: $ARGUMENTS. Check if all tasks are complete."}]}]}}
```

Suppose you also care about unresolved errors and follow-up work. One prompt can cover all three checks:

```json
{
  "hooks": {
    "Stop": [
      {
        "hooks": [
          {
            "type": "prompt",
            "prompt": "You are evaluating whether Claude should stop working. Context: $ARGUMENTS\n\nAnalyze the conversation and determine if:\n1. All user-requested tasks are complete\n2. Any errors need to be addressed\n3. Follow-up work is needed\n\nRespond with JSON: {\"ok\": true} to allow stopping, or {\"ok\": false, \"reason\": \"your explanation\"} to continue working.",
            "timeout": 30
          }
        ]
      }
    ]
  }
}
```

The model's reply must be JSON with `ok`, a `reason` that is mandatory when `ok` is `false`, and optionally `impossible`. Three replies lead to three outcomes:

- `{"ok": true}` lets Claude stop.
- `{"ok": false, "reason": "The last error was not addressed"}` sends the reason to Claude, which continues working.
- `{"ok": false, "reason": "This condition cannot be met", "impossible": true}` says the condition can never be satisfied, so Claude Code allows the stop and the turn ends.

To apply the check to a subagent, use the same format under `SubagentStop`. Only these two events honor `impossible`, and agent hooks ignore it.